# Questions and answers on setting up the Claude Code Action

These answers follow the setup guide for `anthropics/claude-code-action`, the GitHub Action that brings Claude Code to pull requests and issues.

**In what order is a custom GitHub App set up manually?**
There are five steps. The app is created first. A private key is then generated under "Private keys" and downloaded as a `.pem` file, which must be kept secure. Third comes installation, through "Install App" on the app's settings page, onto the repositories where Claude will be used. The app's credentials are then added as repository secrets, and finally the workflow is updated to use the app.

**Can the app's token do more than the app was granted?**
No. The token carries exactly the permissions configured on the custom app. The app must therefore have read/write permissions for Issues, Pull Requests and Contents.

**Which repository secret holds the Claude credential?**
The guide says to choose one of two. `ANTHROPIC_API_KEY` stores an Anthropic API key, which begins with `sk-ant-`. `CLAUDE_CODE_OAUTH_TOKEN` stores a Claude Code OAuth token.

**Who can generate the OAuth token, and how?**
Pro and Max users can create it by running `claude setup-token` locally.

**May a key be posted in an issue so that a teammate can use it?**
No. The guide says never to share API keys or tokens in pull requests or issues.

**Is it acceptable to print workflow variables while debugging?**
The guide says to avoid logging workflow variables that might contain keys.